Mariana builds a small macOS menu bar app and wants Claude to click through it rather than testing each button herself. She types `/mcp` in the Claude Code CLI, and the built-in server she expected, `computer-use`, isn't listed. That server lets Claude open apps, click, type and see the screen.

Her first check is that feature-flag fetching is turned on. After that, each of these conditions has to hold:

- The Mac runs macOS 14 or later.
- Her plan includes computer use, which `/status` confirms.
- She signed in through claude.ai, not through a third-party provider.
- The session is interactive, not started with `-p`.
- On Team or Enterprise, Claude Code is v2.1.336 or later, and an Owner has turned on computer use for the organization.

Team and Enterprise access is in public beta.